AWS CloudTrail is where a side effect of key checks shows up for Claude customer-managed encryption keys (CMEK) stored in AWS KMS. Each time Claude checks such a key, the log gains four access-denied errors. These entries are expected, so their presence does not mean that the key or its policy was set up wrongly. Anyone who would rather not see them can filter them out.